Interval re-warming, which repeats a `max_tokens: 0` request to refresh the Claude prompt cache, is needed only when traffic has gaps longer than the TTL (the entry's time to live). Real requests arriving more often than every 5 minutes keep the cache warm without help, so no interval re-warm should be added for them. Bursty traffic with long idle gaps has two options: re-warm just under the TTL, or switch to `ttl: "1h"` and re-warm less often.